An alerting rule at a plant nursery marketplace compares error messages from its Slack setup service against exact strings, and it keeps missing some. One stored pattern was copied literally:

```text
adding {repositories, Plugins, credentials, or domains} through the Claude Tag API is not enabled for this organization
```

In the documented messages of the Claude Tag API (beta, Claude Enterprise organizations only), braces mark a part that varies, so real responses differ at that spot. The word "place" in a message means a channel or workspace.

The rule can use `error.details.error_code` when a response holds one, together with the HTTP status. Access errors, such as `remote_sessions_not_enabled` for the message above, have status `403`. Settings and channel errors have status `400`, except `environment_not_found`, which has `404`. A code that isn't listed should be handled by its HTTP status, and so should a response with no code.